After her marriage, Ana's primary Google address changed, but Claude still shows the old one. Her admin at an insurance broker, which uses SCIM provisioning from Google Workspace on a Claude Enterprise plan, has been waiting for the routine sync to catch up.

A full re-sync is needed after a primary email change, and also after any attribute mapping change, since an incremental sync will not update existing records. In the Google Admin console, the admin opens the Claude app's Auto-provisioning settings, temporarily suspends provisioning and re-enables it, which triggers a full sync of everyone assigned. Alternatively, removing Ana from the app assignment and re-adding her forces her individual record to re-provision. Before asking her to retry, the admin monitors the provisioning logs for errors and confirms the email matches the SAML sign-in format. Console organizations with SCIM work the same way.